**How to connect and disconnect a personal Microsoft account in Claude**

The Microsoft 365 connector lets Claude work with Outlook and OneDrive from a personal Microsoft account, for example an Outlook.com, Hotmail, Live or MSN account. You need a Free, Pro, Max or Ultra plan, and you don't need an admin. On Team and Enterprise plans the personal option isn't shown.

**Connect**

Choose the personal account in Claude on the web.

1. Find Microsoft 365 in the list and click "Connect."
2. Choose "Personal account."
3. Sign in with that account when prompted.

Once Microsoft 365 is connected to your Claude account, it is also usable in Claude for iOS and Claude for Android.

**If sign-in fails**

Check step 2 first, because a personal account can't sign in through "Work or school account." When Claude never asked which account to connect, Microsoft 365 may already be connected; to switch accounts, disconnect and connect again. If the account type is right, try a different browser, disable ad blockers and privacy extensions that might block authentication popups, or clear cookies and cache and try again.

**Disconnect**

1. Find Microsoft 365 in your connected services.
2. Click "Disconnect."

After this, Claude no longer reads or changes anything in that Microsoft account. One item remains on Microsoft's side: the permission that you gave Claude stays active in your Microsoft account until you remove it there.